**Q: New admin here. One of our Claude Code Security projects suddenly became visible to the whole organization. Is there a record of that anywhere?**

Yes. The Compliance API activity feed, `GET /v1/compliance/activities`, logs it as `claude_code_security_scan_project_visibility_updated`, returned as a `ClaudeCodeSecurityScanProjectVisibilityUpdated` object. This activity records that a scan project was shared with the organization or made private.

Match `scan_project_id` to find your project, then read `action`. It is `"shared"` when the project was opened to the organization and `"unshared"` when it was made private, and `"unspecified"` is also possible. The `actor` field identifies who made the change. An optional `access_via` field tells you how that actor was authorized, for example as `"owner"` or `"organization_admin"`. In your case, look for an event with `action` set to `"shared"`.